A Claude Agent SDK session and its subagents do not have to reason at the same depth. Suppose the main agent debugs at `"high"` while a subagent that only lists directories should run at `"low"`. The session's level goes in the top-level `query()` options, and the subagent's level goes in the `effort` field on its `AgentDefinition`, which wins over the session value. Specifying a level is optional, because Claude Code works one out on its own if none is given. This holds in Python and TypeScript, on models that support the effort parameter.